**`permission_policy` for `glob`, `grep` and `read`**

`permission_policy` is the block that holds the permission policy for tool execution in the `glob`, `grep` and `read` configs of `agent_toolset_20260401`, as exposed by the Anthropic Terraform provider's `anthropic_beta_agents` data source. It contains three nested attributes, all read-only and all of type Attributes: `always_allow`, `always_ask` and `auto`. The schema gives each of them its own nested heading but lists no fields beneath it.

```text
items.tools.agent_toolset_20260401.configs.glob.permission_policy
  always_allow  (Attributes)
  always_ask    (Attributes)
  auto          (Attributes)
```